Clicking through a desktop GIS (geographic information system) is the routine that one Claude marketplace plugin sets out to replace. Its listing says that a user can describe the result they want and have Claude do the work throughout their entire account, from capturing data in the field to producing maps, analysis, apps and reports. The product making this claim is GIS Cloud, which calls itself "an AI-native, cloud GIS platform."